**Guided demo versus breakouts: how the agent is configured**

The guided demo in Anthropic's agent-sdk-workshop repository configures its agent through three booleans, which you flip on or off. The breakouts, which are the workshop's assemble-it-yourself exercises, replace those switches with three kinds of choice. You pick tool categories, you pick sub-agents, and you edit the system prompt directly. In the `00-warmup` breakout these choices appear as `TOOL_CATEGORIES`, `SUBAGENTS` and `SYSTEM_PROMPT`.